**Reference: the 18 tools of the Orla connector for Claude**

Orla is a bookkeeping service whose connector lets Claude read a user's books and do light bookkeeping. The connector provides 18 tools, grouped here by name.

**Tools named for recording and correcting (4)**
- `orla_book_transaction`
- `orla_amend_transaction`
- `orla_set_budget`
- `orla_add_shared_expense`

Every write made through the connector takes an idempotency key, an identifier that marks repeated calls as the same write. Orla's stated purpose for it is that a retried call cannot become a second transaction.

**Listing tools (6)**
- `orla_list_accounts`
- `orla_list_budgets`
- `orla_list_categories`
- `orla_list_payments`
- `orla_list_shared_expenses`
- `orla_list_transactions`

**Risk tools (5)**
- `orla_risk_alerts`
- `orla_risk_case`
- `orla_risk_check`
- `orla_risk_counterparties`
- `orla_risk_trace`

On the subject of risk, Orla's listing attaches a condition to what the connector can see. Open fraud findings on the people a user pays are readable for business spaces with counterparty monitoring, and only for those. Counterparties are the parties on the other side of a user's payments.

**Remaining tools (3)**
- `orla_net_worth`
- `orla_split_balances`
- `orla_whoami`

The four groups hold four, six, five and three tools, which accounts for all 18. Every name begins with the prefix `orla_`; the six listing tools share `orla_list_`, and the five risk tools share `orla_risk_`.